**Worked example: from a manual trial to URL and Files API requests**

A developer wants Claude to describe a photo. She starts without code by adding it to a **User** message block in the Claude Console's Playground. Uploading or dragging it into the chat window of claude.ai would also have worked, and an API request is the third route.

Next she picks a model. Vision is supported on `claude-opus-5-6`, `claude-opus-5-5`, `claude-opus-5`, `claude-opus-4-8`, `claude-opus-4-7`, `claude-opus-4-6`, `claude-opus-4-5-20251101`, `claude-sonnet-5-6`, `claude-sonnet-5-5`, `claude-sonnet-5`, `claude-sonnet-4-6`, `claude-haiku-5-5`, `claude-haiku-4-5-20251001`, `claude-fable-5-2`, `claude-fable-5-1`, `claude-fable-5`, `claude-mythos-5-2`, `claude-mythos-5-1`, `claude-mythos-5` and `claude-mythos-preview`. She selects `claude-opus-5-6`.

Her first Claude API call, written with the Python SDK, references an image hosted online:

```python
import anthropic

client = anthropic.Anthropic()
message = client.messages.create(
    model="claude-opus-5-6",
    max_tokens=1024,
    messages=[
        {
            "role": "user",
            "content": [
                {
                    "type": "image",
                    "source": {
                        "type": "url",
                        "url": "https://platform.claude.com/docs/images/vision-example.jpg",
                    },
                },
                {"type": "text", "text": "Describe this image."},
            ],
        }
    ],
)
print(message)
```

Later she expects to ask about a local copy many times, so she turns to the Files API, which lets her upload once and reuse the returned `file_id`. She opens the file for binary reading, uploads it, and builds a new block:

```python
with open("vision-example.jpg", "rb") as f:
    file_upload = client.files.upload(file=("vision-example.jpg", f, "image/jpeg"))

image_block = {
    "type": "image",
    "source": {"type": "file", "file_id": file_upload.id},
}
```

Placing `image_block` where the URL block stood completes the change, and the text block still follows it. Her code runs on the Claude API. On Amazon Bedrock or Claude Models on Google Cloud (Google managed), she would need a base64 source in place of either version.